After upgrading the server behind his company's Claude apps gateway, an administrator named Kwame compares the settings pushed to Claude Code clients. The values for log and trace export used to read `otlp` and now read `none`, though he changed nothing in `gateway.yaml`.

This is expected. With `telemetry.forward_to` and `listen.public_url` both set, the gateway pushes three exporter selectors: `OTEL_METRICS_EXPORTER`, `OTEL_LOGS_EXPORTER`, and `OTEL_TRACES_EXPORTER`. Each is `otlp` if at least one `forward_to` destination enables that signal and `none` otherwise. Kwame's single destination uses the metrics-only default, so clients receive:

```
OTEL_METRICS_EXPORTER=otlp
OTEL_LOGS_EXPORTER=none
OTEL_TRACES_EXPORTER=none
```

Before Claude Code v2.1.265 on the gateway server, the gateway pushed all three as `otlp`, including for signals no destination opted into. Setting `logs: true` on any one destination changes `OTEL_LOGS_EXPORTER` to `otlp`.